A Ramp employee with a support ticket to solve or a GitHub issue to fix can give the job to an agent, and the same goes for a Sentry error, Linear ticket or Zendesk ticket that needs a look. Rahul Sengottuvelu, Ramp's Chief Technology Officer, listed these requests when he talked with Boris Cherny for Anthropic's Office Hours series. The agent that takes them is Inspect, Ramp's internal background agent.